A game studio's tools programmer has been gluing query strings together by hand to pull Claude spending per title, and wants to move the nightly job to the SDK or the `ant` CLI.

For project and project tag reports in the Usage and Cost Analytics API (beta, header `analytics-usage-cost-2026-08-24`), both tools build the URL forms from three parameters:

* `group_by` (CLI `--group-by`) takes the text that would follow `group_by[]=`, such as `claude_project_id` or `tags.claude_project[cost_code]`.
* `claude_project_ids` (CLI `--claude-project-id`) takes the IDs of the projects to keep.
* `tags` (CLI `--tags`) filters by project tag, which is a key with a value, and nests each key and its values under `claude_project`.

In JSON, the tag filter looks like this:

```json
{"claude_project": {"cost_code": ["CC-4410"]}}
```

Spelling varies by SDK language. Java and PHP use `groupBy`, while C# and Go use `GroupBy` and `Tags`.